**MCP Python SDK: how do I make some data attachable?**

Add a resource, which is data that an MCP server offers for people to attach to a message. Write a function that returns the data, then put `@mcp.resource()` with an address for the resource on the line above it. In version 2 of the SDK, the first two lines look like this:

```python
@mcp.resource("agenda://spring-workshop", mime_type="text/markdown")
async def spring_workshop_agenda() -> str:
```

The decorator is what turns the function into a resource. Check one thing before you add it: unless your function checks who is asking, only add a resource if everyone who can connect to your MCP server is allowed to see the data it returns.